**Q: While the matter-workspace skill in regulatory-legal is dealing with one client's matter, is it allowed to look at my other matters? And does it edit files without asking me?**

The skill, part of the regulatory-legal plugin in Anthropic's claude-for-legal repository, gives Claude an instruction on each point. Reading across matters, meaning across separate clients or engagements, is ruled out unless `Cross-matter context` is `on` in the practice-level CLAUDE.md, the file that holds the practice profile. For edits, the last step of the skill's instructions is "Show the user what changed and confirm before writing." Claude is therefore told to present a change and get confirmation before making it.